**Long quotes in a Claude response that do not show up in output token counts**

A cited Claude API response can display lengthy passages from a document while its output token count stays modest. The model does not spend output tokens on that field; it writes citations in a compact standardized format, and parsing produces the quoted text and location indices. Returning those quotes in a subsequent turn adds no input tokens either. The trade-off is slightly more input once citations are enabled, from document chunking and additions to the system prompt. The uncounted field is `cited_text`.